When a key lacks a scope that a Compliance API request needs, or is the wrong key type, the request fails with 403 Forbidden. Sending it again with the same key is not the fix; a newly created key with the missing scope, or a key of the correct type, has to be used. If the failed call was deleting a project or a file, check organization settings too, because a delete refused by those settings also surfaces as a 403.